# Command Channel APIs Compared: Zoom Video SDK on Web, Linux and Windows

The Zoom Video SDK offers a command channel, a way for participants in the same session to exchange custom messages, on Web and in the native Linux and Windows SDKs. The names and types differ by platform. The Web command channel example in the Zoom plugin of Anthropic's knowledge-work-plugins repository sets them side by side:

| Property | Web SDK | Linux SDK | Windows SDK |
|---|---|---|---|
| Get channel | `getCommandClient()` | `getCmdChannel()` | `getCmdChannel()` |
| Send broadcast | `cmdClient.send(msg)` | `sendCommand(nullptr, msg)` | `sendCommand(NULL, msg)` |
| Send targeted | `cmdClient.send(msg, userId)` | `sendCommand(user, msg)` | `sendCommand(user, msg)` |
| String type | JavaScript string | `const char*` (UTF-8) | `const wchar_t*` (wide) |
| Receive event | `command-channel-message` | `onCommandReceived` callback | `onCommandReceived` callback |

Obtaining the channel is the key difference the example calls out. Web code uses `client.getCommandClient()`, and the method `getCmdChannel()` belongs to Linux and Windows. The object that `getCommandClient()` returns is written as `cmdClient` above.

Argument order also changes. On Web the message comes first: sending it alone broadcasts to every participant in the session, and adding a `userId` as the second argument directs it to one participant. The native SDKs put the recipient first. Both use `sendCommand(user, msg)` for a single participant, and a broadcast passes an empty recipient, spelled `nullptr` on Linux and `NULL` on Windows.

Receiving follows a similar split. Web subscribes to the `command-channel-message` event, whereas both native SDKs deliver commands through the `onCommandReceived` callback.

Each platform represents text in its own way: a JavaScript string in the browser, a UTF-8 `const char*` on Linux and a wide `const wchar_t*` on Windows. For cross-platform compatibility, the example recommends JSON strings as the message format.